# Annotated script: an async batch counter with separate network timeouts

The script below uses the async client of the Anthropic Python SDK to report on Message Batches, which are groups of Claude API requests processed together. The numbered comments match the notes that follow.

```python
import asyncio
import httpx2
from anthropic import AsyncAnthropic

client = AsyncAnthropic(
    timeout=httpx2.Timeout(60.0, read=5.0, write=10.0, connect=2.0),  # 1
)


async def main() -> None:
    first_page = await client.messages.batches.list(limit=20)  # 2
    if first_page.has_next_page():  # 3
        next_page = await first_page.get_next_page()
        print(f"items on page two: {len(next_page.data)}")

    all_batches = []
    async for batch in client.messages.batches.list(limit=20):  # 4
        all_batches.append(batch)
    print(len(all_batches))


asyncio.run(main())
```

1. The `timeout` option takes either a float or an `httpx2.Timeout` object. A float is a number of seconds, so `timeout=20.0` means 20 seconds. The object, available after `import httpx2`, allows distinct read, write and connect values.
2. Claude API list methods are paginated. Awaiting the call yields a single page object.
3. Manual paging asks `has_next_page()` before awaiting `get_next_page()`. The length of `next_page.data` is the item count for that page. A synchronous version drops both `await` keywords.
4. With `async for`, the call is iterated rather than awaited, and the SDK brings in further pages until every item has been seen. The loop sits inside `async def main()`, which `asyncio.run(main())` starts.

The script has no retry logic of its own. The SDK by default retries connection errors, timeouts, 408, 409, 429 and 5xx responses up to two times. One response header outranks the status code in that decision: if `x-should-retry` arrives as `true` or `false`, the SDK does what the header says.